A freelance developer wants to try linking an AI agent to Harness from her own laptop. If the trial goes well, she would like to hand her client something packaged as an extension. She needs to know whether either route is available.

Both are, according to the Claude marketplace listing for the Harness MCP Server, a Model Context Protocol (MCP) server that connects AI agents to Harness. The listing states that the server supports local stdio usage, where stdio means standard input and output. That covers running it on her own machine. The listing also says that the server can be bundled as a Node-based MCPB extension, which covers the packaged version for her client. She can begin with local stdio for the trial and bundle the server as an MCPB extension afterward.